**Q: Using Claude Code over SSH. Clipboard copying is useless here. Alternative?**

Write to a file instead. Claude Code 2.1.72, released March 10, 2026, added the `w` key inside the `/copy` command. Pressing it writes the focused selection directly to a file and bypasses the clipboard entirely, which is why it is useful over SSH.

The steps are short: run the command below, move the focus to the selection you want, and press `w`.

```
/copy
```

The key needs version 2.1.72 or later, so run `claude --version` on the machine where Claude Code is installed if `w` does nothing.